**Which model succeeds Claude Fable 5?**

Developers who use Claude Fable 5 for research, knowledge work, or long-running agentic coding can move to its successor at the same $10 / $50 USD per million tokens. The newer model, released September 1, 2026, has always-on adaptive thinking, takes a 1M token context window by default, and writes up to 128k output tokens. It is Claude Fable 5.1, with the model ID `claude-fable-5-1`. Project Glasswing participants got a second model that day with those same limits, thinking behavior, and price: Claude Mythos 5.1, `claude-mythos-5-1`.